**Q: We already use `anthropic_beta_tunnel` in our Terraform configuration. I'm assuming the credentials that work there also work for looking up the tunnel's CA certificate. Correct?**

Yes, that holds. In the Anthropic Terraform provider (`anthropics/anthropic`, public beta), the API behind the `anthropic_beta_tunnel_certificate` data source accepts the same credentials and organizations as for `anthropic_beta_tunnel`. A credential and organization that the API accepts for `anthropic_beta_tunnel` are also accepted when you read a CA certificate attached to a tunnel, and the certificate data source's documentation describes its access by pointing to the tunnel's rather than listing separate requirements.